**Q: I found a file called "Smart Embed Event Contract" while looking through a Claude plugin for Zoom. What is it for?**

It is a reference file in the phone skill of the Zoom plugin, a partner-built Claude plugin for planning, building and debugging Zoom integrations. The plugin lives in Anthropic's knowledge-work-plugins GitHub repository, and the file's path there is `partner-built/zoom-plugin/skills/phone/references/smart-embed-event-contract.md`.

The Smart Embed Event Contract covers four things. It lists the core initialization and command messages, such as `zp-init-config` and `zp-make-call`. It lists the core event types that Smart Embed emits, such as `zp-call-ringing-event`. It gives field-level reliability notes on `callId`, `callLogId` and `event.id`. It closes with security and resilience practices, including validation of `event.origin`.